A data engineer plans to rename a column in an orders table. Before touching it, he needs to know where its values come from and what else depends on it.

This is a question of technical lineage, the path that data takes from where it originates to where it is used. Upstream means toward the origins, and downstream means toward whatever consumes the data. Collibra's MCP server, available as a plugin in the Claude marketplace, connects AI assistants to an enterprise data intelligence platform, and its listing says that users can explore both upstream and downstream technical lineage. Four lineage tools are listed:

- `get_lineage_upstream`
- `get_lineage_downstream`
- `get_lineage_entity`
- `get_lineage_transformation`

His question about where the values originate points upstream, and his question about what depends on the column points downstream.